Attracting strong, self-aware candidates, rather than checking an HR box, is what Anthropic's Small Business plugin asks a job posting to do. That aim is written into a reference file whose structure Claude is instructed to follow each time it drafts a job post. The file is called the Job Post Structure Guide, and it belongs to the plugin's job-post-builder skill in the anthropics/knowledge-work-plugins repository on GitHub.